Whenever an estate agency lists a luxury property, its listing-writer backend does a small dance: it updates the saved agent with a grander tone, starts the session, and then updates the agent back. A request that arrives between those steps gets the wrong voice.

Claude Managed Agents (beta) removes the need to touch the saved agent. On session create, `agent` accepts the `agent_with_overrides` form, and the fields supplied in it override the agent's configuration for that session only. It takes an `id`, an optional `version`, and optional `model`, `system`, `tools`, `mcp_servers` and `skills`. In TypeScript, the value for `client.beta.sessions.create` looks like this:

```typescript
agent: {
  type: "agent_with_overrides",
  id: "agent_abc123",
  system: "Write in a refined tone for high-end homes.",
}
```

If the agency also overrides `model`, it should include `effort` there. Otherwise the session uses the overriding model's default effort level.